A pub-quiz generator in PHP wants every round to contain questions with the same two parts, a prompt and an answer. So far the developer describes that shape in a paragraph of instructions and loops over the result looking for missing keys.

Structured outputs let the JSON schema carry that shape. In the Claude PHP SDK, an array property gains an `items` schema (the definition of each element) only when its elements are a nested `StructuredOutputModel` and you declare which class:

```php
use Anthropic\Lib\Attributes\Constrained;
use Anthropic\Lib\Concerns\StructuredOutputModelTrait;
use Anthropic\Lib\Contracts\StructuredOutputModel;

class Question implements StructuredOutputModel
{
    use StructuredOutputModelTrait;

    public string $prompt;
    public string $answer;
}

class Round implements StructuredOutputModel
{
    use StructuredOutputModelTrait;

    #[Constrained(itemClass: Question::class)]
    public array $questions;
}
```

A docblock is the alternative: `/** @var Question[] */` above the property declares the same element type. Scalar lists such as `string[]` or `int[]` get no `items` and stay a plain `{"type":"array"}`.